Drafting a product requirements document (PRD) and then splitting it into user stories is work that Claude can do with a team's Craft.io data connected. The drafting takes account of three things held in that product management platform: feedback, objectives and key results (OKRs), and existing work items. On Craft.io's Claude marketplace listing, this capability goes by the name "Specs."